Merch Maker, a custom merch plugin on the Claude marketplace, limits its offers to products and designs it can actually make, according to its listing. As a result, a request for something Merch Maker does not sell is met with a plain answer. Along with that answer, the plugin shows the closest products that it does sell.